To authenticate a download of a Claude-generated file (one the assistant created via tool use), the Compliance API's reference example passes the key as a bearer token. It also sets the version value `2026-10-21` in the `anthropic-version` header. The optional `x-api-key` header does not appear in that example; the credential travels in `Authorization: Bearer $ANTHROPIC_COMPLIANCE_API_KEY` on the request to `GET /v1/compliance/apps/chats/generated-files/{claude_gen_file_id}/content`.